# Worked Example: An MCP Server for a Database

Suppose a team wants an AI application to answer questions from a database using the Model Context Protocol (MCP), protocol version `2026-07-28`. The team writes an MCP server, a program that provides context, and the application connects to it through an MCP client. One server can offer all three server primitives, each with a distinct role.

**What the server exposes**

- Tools for querying the database. A tool is an executable function that the AI application invokes to carry out an action, and running a query is such an action.
- A resource that holds the database schema. A resource is a data source that gives the application contextual information, and the schema is information to read, with nothing to execute.
- A prompt (a reusable template) containing few-shot examples of how to interact with the tools.

**How a client might use it**

1. The client calls `tools/list` to discover which tools are available. Each primitive type has a discovery method of the form `*/list`.
2. It retrieves the schema resource with `resources/read`.
3. It obtains the few-shot template with `prompts/get`.
4. It provides the listed tools to a model.
5. When the model calls a query tool, the client executes it with `tools/call`.

Step 1 matters because discovery through `*/list` allows listings to be dynamic. The client learns the available tools by asking the server.

The same division applies beyond databases. File operations and API calls are further examples of tools, all executed through `tools/call`. File contents, database records and API responses are further examples of resources, all retrieved through `resources/read`.